**`invalid_request` versus `invalid_scope` at the PAR and token endpoints**

`invalid_request` and `invalid_scope` separate parameter problems from scope problems at the pushed authorization request (PAR) and token endpoints of Claude Platform OAuth (beta). `invalid_request` covers a required parameter that is missing or invalid: no `state`, no PKCE challenge, or a `user_profile_id` that isn't an active user profile in your organization. `invalid_scope` covers, among its causes, a scope that isn't allowed for the app and a billing connection refresh that sends a `scope` parameter.